A question shown as a modal with selectable options needs an interface that knows a question is being asked. Claude Code gets this by making question-asking a tool of its own. Developers building agents on the Claude API can follow the same pattern for any action that benefits from purpose-built UI: promote it to a dedicated tool, so the code handling Claude's tool calls has a specific hook to render.